For a veterinary clinic's annual software review, a developer has to explain why an appointment-reminder writer built in 2023 stopped producing text late in 2024. Nobody had touched the code, and the practice manager wants a timeline.

The tool called a Claude Instant model, and Anthropic's deprecation history explains the outage. On September 4, 2024, Anthropic notified developers using the Claude 1 and Claude Instant models that those models would be retired. The retirement followed on November 6, 2024. A retired model is no longer available for use, so requests to it fail.

Those dates apply to Anthropic-operated platforms such as the Claude API. Partner-operated platforms, including Amazon Bedrock, set their own schedules. To bring the reminder writer back, the developer points it at `claude-haiku-4-5-20251001`, the recommended replacement for every Claude 1 and Claude Instant model.